**Q: Ran `docker compose up -d` for my MCP tunnel. How do I know it worked?**

Check two logs, as the `/create-docker-mcp-tunnel` command in the mcp-tunnels plugin does from the deployment directory:

```bash
docker compose up -d
sleep 5
docker compose logs mcp-proxy | grep -i "route configured"
docker compose logs cloudflared | grep -i "Registered tunnel connection"
```

A healthy Anthropic MCP tunnel shows one `route configured` line for each route in the mcp-proxy log, and four `Registered tunnel connection` lines in the log of cloudflared, the tunnel agent. The containers need a few seconds to start, so an empty first result is not a failure: run the two greps again. Move on to troubleshooting only if they stay empty.